The developer of a sewing pattern assistant retyped fabric photos and pattern sheets as plain-text descriptions, assuming that Claude could only reuse text between turns. Prompt caching on the Claude Messages API, which lets a request resume from a prefix the API has already processed, covers far more than text.

Tool definitions in `tools` can be cached, such as her yardage calculator, and so can content blocks in `system`. Inside `messages.content`, text, tool use and tool result blocks are cacheable in both user and assistant turns. Images and documents are cacheable in user turns, so the original photos and pattern files can go in directly.

She can mark individual blocks with `cache_control`, or set it once at the top level for automatic caching in Python:

```python
import anthropic

client = anthropic.Anthropic()

response = client.messages.create(
    model="claude-opus-5-6",
    max_tokens=1024,
    cache_control={"type": "ephemeral"},
    system="You help home sewers adjust patterns.",
    messages=[{"role": "user", "content": "How do I lengthen this sleeve?"}],
)
```